A crossword-clue generator built on Claude has been through four rounds of tuning, and its author's notes have become a scroll in which round 2's guesses still contradict round 4's findings. The Claude API eval hill-climbing loop (`/claude-api hillclimb`), which repeatedly changes an app and reruns a fixed eval, avoids this with a file called `narrative.md`.

The file has two parts in a fixed order. The current status table, with one row per round, sits at the top. Beneath it is one short model-written paragraph saying which variant is winning and why. After every scored round the file is overwritten wholesale. Nothing is appended, because `narrative.md` is a snapshot of the story so far and not a log, so outdated conclusions are replaced by the current reading.